**Retiring an old service and tidying up after it. What's the Python call to drop its Claude Tag domain entry, and is there a catch?**

Call `delete` with two IDs: the entry's `apr_` ID first, and the Bundle's `capp_` ID as `bundle_id`. This uses the Anthropic Python SDK with the Claude Tag API (beta, Claude Enterprise organizations only) and a key that has `write:claude_tag`:

```python
client = anthropic.Anthropic()

deleted = client.beta.organization.claude_tag.bundles.domains.delete(
    "apr_01Tk7mWb4XcQ9dF2yLs8Vn3e",
    bundle_id="capp_011CZkZjLP1cWxj5EtMmdgbq",
)

print(deleted.bundle_domain_id)
```

The catch is that removing either an allow entry or a block entry can widen Claude's network access. The environment, meaning the sandbox Claude works in, might allow requests that the entry stopped. Read-only entries can't be deleted through the API.